**Q: I'd guess the toughest part of ABC Legal's agent rollout was the Git workflow for non-developers rather than the AI. Is that what happened?**

Yes. CTO Brandon Fuller found that the hard part was getting business users comfortable with cloning a repo and working in Git and pull requests, more than anything about the AI itself. It worked, and quickly, but it was a real hurdle, and he would like the tooling itself to make it easier. ABC Legal also spent real time building scheduled tasks and local routines before moving to Claude Managed Agents, largely because the product had only just launched in beta. As of Anthropic's August 17, 2026 story, Fuller's advice is to skip that detour and go straight to Managed Agents.